**When the repository is too heavy to upload**

Chloe's design-tool repository has years of history and plenty of images, and it has no git remote. She wonders whether `claude --cloud` can send it to a Claude Code cloud session at all, or whether she must trim it by hand first.

Without a remote to clone, Claude Code can bundle the local repository and upload it, within two basic limits. The directory must be a git repository with at least one commit, and the bundled repository must be under 100 MB.

Exceeding the size doesn't fail immediately. A larger repository falls back to bundling only the current branch. If that is still too big, Claude Code falls back to a single squashed snapshot of the working tree. The upload fails if that snapshot is still too large, and Chloe would then need to reduce what the repository holds.